`sessions.create()` is the second of two steps in starting a multiagent session on Claude Managed Agents (beta, header `managed-agents-2026-04-01`, which the SDK sets automatically on `client.beta.agents.*` and `client.beta.sessions.*` calls). Step one happens on the agent: the coordinator, which is the agent that delegates to others, is updated with its `multiagent` configuration. Only after that is the session created, and it references the coordinator. The session call itself does not carry the roster of subagents.